**`docker compose up --build -d` gave me my prompt back. That means self-hosted Claude Managed Agents is ready for requests, doesn't it?**

Not necessarily, so look for two signals. The first is in the server's log:

```bash
docker compose logs -f cma-server
```

Wait for a line containing `msg="cma-server listening"`, then press Ctrl+C to stop following the log. The second is the readiness endpoint:

```bash
curl -s http://127.0.0.1:8400/cma-server/readyz
```

A server that is ready replies with `"status":"ready"`. Seeing `"status":"degraded"` in the first few seconds after start is possible, because the server's first checks are still running; try again shortly. If `degraded` persists, or the reply is `"status":"not_ready"`, it's time to troubleshoot.